After an admin set up short-lived tokens for a newsroom's headline-testing job in CI, the job kept behaving as though nothing had changed. An old secret was still defined among the pipeline's environment variables.

That variable, `ANTHROPIC_API_KEY`, explains it. Whenever it is set, the Claude SDK and the `ant` CLI use it. They don't look for Workload Identity Federation, the short-lived token method for CI, servers, and clusters, or for a CLI sign-in made with `ant auth login`.

Among these credentials, the order is:

1. A credential that the code passes directly to the SDK.
2. `ANTHROPIC_API_KEY`.
3. A CLI sign-in or Workload Identity Federation, which are looked for only when the variable isn't set.

The newsroom should unset the variable wherever the job runs and check whether its code hands the SDK a credential of its own.